Whether a verified organization builds on Amazon, Microsoft or Google cloud services, or calls Anthropic directly, there is a route to the Mythos 5 model. Amazon Bedrock and Microsoft Foundry each carry it, Claude Models on Google Cloud carries it in both a Google managed and an Anthropic managed form, and the Claude API is the fifth option. Verification through an Anthropic program is still required to use Claude Mythos 5.